# How request options work in the Anthropic Go SDK

The Anthropic Go SDK, the Go library for the Claude API, is configured through the functional options pattern. Each function in its `option` package returns a `RequestOption`, which is a closure that mutates a `RequestConfig`. An option has two possible homes. Handed to `anthropic.NewClient(...)`, it shapes every request the client sends. Appended as a trailing argument to a single method call, it applies to that call.

Headers show how the two levels interact. A header set on the client with `option.WithHeader` goes out with all requests, and a call that passes `option.WithHeader` with the same name replaces the client's value for that request.

```go
client := anthropic.NewClient(
	option.WithHeader("X-Some-Header", "custom_header_info"),
)

message, err := client.Messages.New(context.TODO(), anthropic.MessageNewParams{
	MaxTokens: 1024,
	Messages: []anthropic.MessageParam{
		anthropic.NewUserMessage(anthropic.NewTextBlock("What is a quaternion?")),
	},
	Model: anthropic.ModelClaudeOpus5_6,
},
	option.WithHeader("X-Some-Header", "some_other_custom_header_info"),
	option.WithJSONSet("some.json.path", map[string]string{"my": "object"}),
)
```

This call sends `some_other_custom_header_info` as the value of `X-Some-Header`, while other calls on the same client keep sending `custom_header_info`.

The second per-request option works on the body. `option.WithJSONSet` inserts a field that is not part of the documented parameters, and its first argument is a path written in sjson syntax. In the example, the object `{"my": "object"}` is placed at `some.json.path`.

One more option is worth knowing early: `option.WithDebugLog(nil)`, which might be helpful when a request needs debugging. It is passed in the same way as the others.